**Q: When I see `answer_box` or `cards` in a `lesson.json` from `k12-lesson-plan-creation`, I read those as layout instructions. Is that how they work?**

That reading is mistaken. The skill, from Anthropic's anthropics/k12-teacher-skills repository, treats its block types as a content inventory, and a block is picked by what the content is rather than how it should look. An `answer_box` means there is room to write here. A `callout` marks a task, a note, a support or the standard. A `fill_table` is a grid that students fill in, and `cards` are parallel items. Two types concern placement: `group` says that its blocks stay together, and `page_break` says that a new page starts.